To spare Claude from rebuilding a fitted traffic model on every turn, a city planning dashboard makes it save each variable to disk and reload them at the next question. The developer would like the variables to simply still be there.

Newer versions of the code execution tool, Claude's sandbox for Bash and files, support that. With `code_execution_20260120` or later and programmatic tool calling, where code running in the sandbox calls the request's other tools, the Python interpreter state persists across requests that reuse the same container. Variable bindings are part of that state.

```python
tools=[{"type": "code_execution_20260120", "name": "code_execution"}]
```

The app must also pass back the container ID from an earlier response, since a request otherwise gets a new container. Claude Haiku 4.5 is an exception: it accepts the newer tool types, but programmatic tool calling and this state persistence aren't available on it, so they behave like `code_execution_20250825`.